**Q: I skimmed the Monk page in the Claude marketplace and remember about half of its tools being about customers, including one with Stripe in the name. Did I get that right?**

Yes. Five of the ten tools listed for the Monk MCP server, the plugin that connects AI assistants to the Monk Finance Platform, relate to customers. They are `get_customer`, `list_customers`, `list_customer_balances`, `get_customer_activity` and `get_customer_by_stripe_id`. The last of these is the one with Stripe in its name. The other five tools on the marketplace listing are `get_invoice`, `list_invoices`, `get_invoice_conversation`, `list_ar_conversations` and `list_organizations`.